`503` joins the `400` errors as a status that the Plugins API can return while the customer-managed encryption key of a Claude Enterprise organization is unavailable. It can appear on any affected request: a read, a list, an archive download, a plugin create, a version create, a served-version change, or a delete. Reads and lists normally succeed in that state with the encrypted fields set to `null`, but they are not exempt from this status.